**So if the planning tool is down and I don't have the number handy, the doc shows a gap instead of an estimate. Correct?**

Correct. The `/pre-meeting` skill in Claude for Financial Advisors tells Claude never to fabricate performance numbers, plan probabilities or client details. When a data source is unavailable and the advisor can't provide the data either, the affected part of the prep document is shown as pending. If the planning platform, such as MoneyGuide, can't be reached and the advisor has no probability of success to supply, Claude doesn't invent one. The same skill also bars research-platform findings from standing in for a missing household, portfolio, plan or meeting fact.